`budget=None` in the Python SDK removes the per-run spending cap from a Claude Managed Agents (beta) scheduled deployment; the raw API form is `"budget": null`. The equivalents elsewhere:

- TypeScript: `budget: null`
- Ruby: `budget: nil`
- Go: `Budget: param.NullStruct[anthropic.BetaManagedAgentsBudgetLimitParam]()`
- Java: `.budget(Optional.empty())`
- C#: `Budget = null`
- PHP: `requestOptions: ['extraBodyParams' => ['budget' => null]]`
- CLI: `--budget null`
- Rust: `.budget(Nullable::Null)`

Removal is reversible on a deployment, which can be given a budget again later. A session cannot.